**Company sign-in on Bedrock needs two more keys**

Tomás, a cloud engineer, is moving his company's Claude Desktop deployment on Bedrock to employee logins. He has entered the identity provider details and expects the app to find the available models by itself.

It won't. Claude Desktop v2.7032.0 (2026-09-22) added `inferenceCredentialKind: "external-idp"` for third-party (3P) deployments, letting users sign in through the organization's OpenID Connect identity provider. On the Bedrock provider, the user's token is sent as the Bearer credential to a proxy that validates it. Two requirements follow:

- `inferenceBedrockBaseUrl` is required, because requests go to that proxy.
- The models must be listed in `inferenceModels`, because there is no model discovery in this setup.

Tomás sets both keys alongside `inferenceIdpOidc` and `inferenceIdpAuthFlow`, which configure the sign-in itself.